The Intuition Pumps skill in Anthropic's bio-research plugin tells Claude to begin, when the user is ready, with the Phase 1 questions, which gather context such as research area, strengths and constraints. Its key message is that spending extra time on problem choice is the highest-leverage activity in science. It adds: "A well-chosen problem executed reasonably well will have more impact than a mediocre problem executed brilliantly."